# Decision guide: a streamed, tool-using turn that met a refusal

Server-side fallback is a beta (`server-side-fallback-2026-07-01`) on the Claude API and Claude Models on Google Cloud (Anthropic managed). It passes a refused request to another model and marks each handover with a `fallback` content block. An agent that streams and uses tools can work through these questions before its next request.

**Did the handover happen?** A refusal in a stream isn't retried while a tool-use block is open, whether for a client, server or MCP tool. The refusal is returned, and the open block's input can be cut off. Five other conditions have the same outcome, in which the previous model's refusal stands and later `fallbacks` entries stay unused:

- The fallback model is overloaded or rate limited.
- The workspace sets a rate limit of 0 for it.
- The category of the refusal is excluded.
- Default routing offers no model for that category.
- A compaction summary was declined.

**If it happened partway through, where is each tool call?** Compare its position with the last `fallback` block.

| Block and position | When resending the assistant turn |
| --- | --- |
| `tool_use` before it | Omit it, and don't send a `tool_result` |
| `server_tool_use` before it, with a result | Send both |
| `server_tool_use` before it, with no result | Omit it |
| Any block after it | Send it |

**Can the marker be deleted or moved to tidy the history?** No. Its position is what the API uses to validate the surrounding thinking. If a request includes thinking from before and after the handover, a missing or moved `fallback` block causes a rejection.

**Is Resumable Messages enabled?** If so, different rules decide which blocks stay in `content`.